**One field that proves a Safety Case response arrived**

*Q: Building a review dashboard. Which value should turn the "Anthropic received it" badge green?*

Use `status.reason.type`. In Enterprise Frontier Safeguards (beta), Anthropic rewrites the Safety Case file in your Case bucket after it reads a valid response file, and a reason type of `responded` in that rewritten file confirms that the response was received. This Python check takes the parsed Safety Case JSON:

```python
def response_confirmed(case):
    reason = case["status"]["reason"]
    return reason is not None and reason["type"] == "responded"
```

A `False` result isn't evidence of failure. `status.reason` can be `null` even when Anthropic has your response, so show that state as unconfirmed. On Claude Platform, the Safety Cases API always gives a reason.